On her ARM laptop, a developer compiled a small route-optimizing helper for a street-cleaning scheduler. She plans to hand the binary to an agent and wants to know which build target to pick before anything fails with a format error.

For Claude Managed Agents (beta) in a `cloud` environment, the target is fixed. The sandbox, an isolated Linux container on Anthropic-managed infrastructure, runs Ubuntu 24.04 LTS on the x86_64 architecture, also called amd64. Her ARM build is aimed at the wrong processor family. She can rebuild for x86_64 Linux, or give the agent the source code and let it compile with a pre-installed toolchain such as GCC 13.

Ubuntu 24.04 LTS and amd64 describe `cloud` environments only. A self-hosted sandbox runs on your infrastructure and has whatever your worker provides.